**Denied file access in Claude.ai as a compliance activity**

When Claude.ai refuses a user access to a file, the denial is recorded as an activity in the Compliance API. Someone reviewing these denials can call the list endpoint and narrow the results with the `activity_types[]` query parameter, which filters activities by type. The type to pass is `claude_file_access_failed`:

```
GET /v1/compliance/activities?activity_types[]=claude_file_access_failed
```